**Where the hill-climbing report forgives and where it doesn't**

Some input variation is tolerated by the report adapter used when hill-climbing a Claude-powered app on an eval (`/claude-api hillclimb`), and some is not. Undeclared metrics are fine, since the union of grade keys across rows substitutes for a `metrics` list missing from `_state.json`. Case identifiers have three accepted names: `prompt_id`, `id` or `case_id`. Latency and other performance measurements get no aliases, so a `results.jsonl` row must spell its perf keys exactly, as in `latency_s`.